A Claude Code agent's Slack access grant or dedicated-agent assignment can span an entire workspace rather than a single channel. The Claude Compliance API (`GET /v1/compliance/activities`) signals this by leaving `slack_channel_id` empty. The convention holds for access scope activities, which record access being granted or revoked (`ccr_agent_slack_access_scope_created`, `ccr_agent_slack_access_scope_deleted`), and for binding activities, which record assignments (`ccr_agent_slack_binding_created`, `ccr_agent_slack_binding_deleted`). Read the empty string as workspace-wide scope, not as missing data.